All 12 plugins in Anthropic's claude-for-legal repository share one set of company details, so changing the company name, industry, jurisdictions, practice setting or stage reaches beyond product legal work. Such edits are saved in `~/.claude/plugins/config/claude-for-legal/company-profile.md`, and any plugin that reads the jurisdiction footprint then sees the new value. Routing the edit to that file and pointing out its reach are instructions to Claude in the product-legal plugin's `/product-legal:customize` skill.